A game studio's platform team reviews all infrastructure changes through pull requests. Claude's behavior in Slack is the exception: it lives in a spreadsheet that someone updates after clicking through settings. The team wants it handled like everything else.

The Claude Tag API, in beta for Claude Enterprise organizations, covers this. It manages Claude Tag, meaning Claude as a teammate that answers mentions in Slack threads. The studio can use it to:

- turn Claude on only in approved channels
- keep the configuration in version control
- manage Claude Tag with Terraform
- audit Claude Tag settings
- have a script give a channel its tools

Automation does not reach everything, though. Some tasks stay in claude.ai, and connecting a Slack workspace is one of them. When the studio adds a workspace for a new title, a person connects it in claude.ai.